**Catching common Zoom Contact Center failures before deep debugging**

When a Zoom Contact Center integration breaks, a short round of checks can surface the most frequent failures before any deep debugging begins. Those checks are collected in the Contact Center 5-Minute Preflight Runbook, stored at `skills/contact-center/RUNBOOK.md` inside the partner-built Zoom plugin of Anthropic's knowledge-work-plugins repository on GitHub. The skill does not require this file: it starts from `SKILL.md`, and the runbook is only a recommended operational convention.